Long model answers look cut off in a developer's trace viewer, although her application received them whole. She wants to find out whether a size limit is shortening them on export.

The Anthropic Terraform provider can show her. Its `anthropic_telemetry_destination` data source describes an OpenTelemetry destination, the OTLP/HTTP endpoint that receives a workspace's spans. The read-only field `traces.max_content_bytes` is a Number that gives the most bytes of content one exported span can contain. The API shortens longer content to this size before it delivers the span, so content over the limit arrives at her collector already shortened.

If the field is `null`, the destination has no limit of its own, and only the API's maximum applies. A `null` value therefore does not mean that content is unlimited. The limit is counted in bytes and applies per exported span.